**Get Review Case (Claude API, beta)**

Get Review Case is a beta endpoint of the Claude API that reads one compliance review case. Its method and path are `GET /v1/compliance/review/cases/{case_id}`. A review case is a record of an organization's messages that Anthropic flagged and sent to that organization to review. The caller puts the case's ID in the path, and a successful request returns that single case as a `BetaComplianceReviewCase` object. An Admin API key with the `read:compliance_review_cases` scope can make the call.